The research team at a media company wants a break from the company-wide script that runs before Claude Code edits files. Their administrator, Kofi, saves different hooks in the team's policy, expecting them to replace the company-wide ones.

In the Enterprise Admin Console, hooks in a group's policy add to the organization-wide hooks. To switch them off for one group, Kofi opens **Organization settings > People > Permission policies**, opens the group's policy, and puts this in the JSON of its **Claude Code** section:

```json
{
  "disableAllHooks": true
}
```

For that group, this turns off the console's hooks (commands run at events such as tool calls) and status line. It also turns off the developers' own hooks and status lines. Hooks and a status line from a computer's managed settings still run. Console hooks require Claude Code 2.1.336 or later.